A property-listing service has two leftover setups for its description-writing agent. One was a typo that never ran anything. The other served last year's listings, and the team wants it closed to new work without removing it.

In Claude Managed Agents (beta) these setups are environments, and each can be either deleted or archived:

```
DELETE /v1/environments/{environment_id}
POST   /v1/environments/{environment_id}/archive
```

Delete suits the typo. DeleteEnvironment deletes the environment and answers with status 204, so that is the success code to check for. Archive suits last year's setup. ArchiveEnvironment makes the environment read-only, lets existing sessions continue, and stops new sessions from referencing it. That state is terminal, with no unarchive. In Python and TypeScript the methods are `client.beta.environments.delete` and `client.beta.environments.archive`; raw requests need `anthropic-beta: managed-agents-2026-04-01`.